**Q: Our team pays for Claude and I'm an admin, but I can't find audit logs anywhere. Are they included with every paid plan?**

No. Audit logs in Claude are available for Enterprise organizations only, so being on a paid plan isn't enough by itself. If your organization isn't on Enterprise, the feature isn't offered to it.

If you are on Enterprise, check your role next. The export is available to organization Owners and Primary Owners, who normally find it under Organization settings > Data and Privacy as the "Export logs" button. An audit log is a record of events in the organization, such as sign-ins, invites and project changes, along with when each entry was written.